A junior backend developer, new to on-call duty, has a habit of opening the application log the moment an alert fires. While working through Anthropic's "Ship Your First Managed Agent" workshop in the anthropics/cwc-workshops repository, he wonders whether the agent he is building is supposed to begin the same way.

It is not. The workshop's `incident-triage-runbook` skill, the SRE team's procedure for latency and error-rate incidents on a fictional e-commerce stack, opens its order of operations with this line: "Pull deploys for the last 6h. Don't open the log first." The first action is therefore to fetch the deploys from the previous 6 hours. The log comes in at step 4, where it serves to confirm a cause that the deploy timing and the diff already point to. The runbook also asks anyone who changes the order to say why in #sre.